# Design note: migration edits that go beyond the model ID

Moving an application to a newer Claude model touches how requests are shaped and how responses are read. The `/claude-api migrate` subcommand of the `claude-api` skill, which is bundled with Claude Code, makes several edits of this kind.

**Refusals are checked first.** The migration inserts a test for `stop_reason: "refusal"` ahead of the code that reads response content. If a codebase has fallback logic written against earlier preview shapes, that logic is updated too.

**Refused requests are retried.** A fallback is the code path that retries a refused request. The skill sets it up through one of three mechanisms: server-side fallback, typically written `fallbacks: "default"`; the SDK middleware; or a fallback credit. This setup applies to these target models:

| Family | Target models |
| --- | --- |
| Fable | Claude Fable 5.2, Claude Fable 5.1, Claude Fable 5 |
| Opus | Claude Opus 5.6, Claude Opus 5.5, Claude Opus 5 |
| Sonnet | Claude Sonnet 5.6, Claude Sonnet 5.5 |

**Prefill gives way to structured outputs.** Code that writes the start of the assistant message itself is using prefill. The migration rewrites those patterns as structured outputs wherever that conversion is applicable.

**The platform limits the edits.** The skill detects which cloud platform the code targets. Model ID formats peculiar to a platform survive, such as the `anthropic.` prefix used on Amazon Bedrock. When a feature is unavailable on a partner-operated platform, the change for that feature is left out.